From 77.8% up to 93.5%: that is the spread when four models ran Anthropic's internal agentic-coding benchmark alone with effort held at the same level. The bottom score was Claude Sonnet 5.5's and the top was Claude Fable 5.2's. In between came the released Claude Fable 5.1 with 85.7%, solving 317 of 370 tasks on October 7, 2026, and Claude Opus 5.5 with 88.4%, the only result based on five attempts per task instead of one. The shared effort level was `high`.